A gallery tile that shows nothing in a Zoom Meeting SDK Custom UI app on Windows matches a gotcha described in the partner-built Zoom plugin's example (anthropics/knowledge-work-plugins). Elements created with `VideoRenderElement_NORMAL` display specific participants, and according to the example they remain empty unless they are given a user to display. The example takes each ID from the participants list and passes it to `Subscribe(userId)`:

```cpp
unsigned int userId = pUserList->GetItem(i);
pNormal->Subscribe(userId);
```